Chloe moved from the search team to the checkout team three weeks ago, and her two managers disagree about the date. The gateway administrator, Ravi, wants to see which groups her Claude Code sign-in carried on each day.

From gateway v2.1.317, the Claude apps gateway keeps a `principal_groups` table. It records the identity provider (IdP) groups in each principal's tokens by UTC day, where a principal is a developer such as Chloe. This differs from `principal_emails`, which holds last-seen groups. The table contains PII.

Each row is retained for `admin.identity_retention_days`, 90 by default, counted from the row's own day rather than from Chloe's last activity. Rows from three weeks ago are within the default window, but rows from six months ago have been removed by the hourly sweep.